Trimming a clip in a web-based audio editor means dragging a handle along the waveform. A radio station's developer, building on `claude-opus-5-6`, wants to describe that drag by element names and needs to know which shapes the handler will receive.

In the browser use tool (`browser_toolset_20260801`), a drag is expressed only with `CoordinateTarget`: `"type": "coordinate"` plus `x` and `y`, both integers in viewport pixels. `left_click_drag` uses that shape at both ends:

```json
{
  "from": { "type": "coordinate", "x": 120, "y": 400 },
  "target": { "type": "coordinate", "x": 480, "y": 400 }
}
```

Four more members take coordinates and nothing else: `left_mouse_down`, `left_mouse_up`, `mouse_move` and `scroll`. The handlers for `left_click`, `right_click`, `middle_click`, `double_click`, `triple_click` and `hover` need more flexibility, because those members accept either a coordinate or an element reference, so they should branch on `target.type`.